"Certify query" in Claude Data can be turned off as well as on. To remove a certification, the user turns off "Certify query" and clicks "Save." Dashboards that use that query then lose their certified badge. Certified queries, the official queries a data team has approved for Claude to reuse, are in beta; they are on by default on Team plans and off by default on Enterprise plans.